**Claude Haiku 5.5 in a long agent prompt**

*Newbie question. I inherited a Claude Haiku 4.5 agent with a very long prompt and some custom tools. What do I need to study before pointing it at Claude Haiku 5.5?*

Open "Prompting Claude Haiku 5.5", the guide that describes differences from Claude Haiku 4.5. Two of its topics match your setup closely: early stopping in long agent prompts, and JSON output with your own tools. Six others are covered too: effort levels, search, verification on coding tasks, mid-turn user messages, system prompt adherence in chatbots, and safeguard refusals. Once you have read it, apply the general techniques in Anthropic's "Prompting best practices" guide.